# Runbook: long Claude jobs on short-lived workers

This runbook is for a queue whose workers are recycled well before an hour has passed. Jobs call the Claude API with Resumable Messages, the beta feature (header `resumption-2026-10-08`) that pauses a long turn and returns a resumption token for continuing it.

## Before launch

- **Shorten the server timeout.** It is the setting that makes a turn pause sooner, and it should be lowered whenever a request can't run for 60 minutes.
- **Pick a per-turn limit.** The number of pauses in one turn can be large, so the application has to supply the ceiling.

## At every pause

Write these items to the job record:

1. The request.
2. All complete blocks of the turn so far.
3. The last token, with the time that it arrived.
4. The latest `container` ID, if the turn has one.
5. Any incomplete text.

Items 1 to 4 are what a later request needs in order to resume, and the token alone is not enough. Item 5 is insurance: it is there for the case in which the turn has to be continued without a token.

## When a worker picks up a job

Check the token's age first. A token expires after 24 hours, so schedule paused jobs to run again inside that window.

## When to stop resuming

End the loop as soon as either condition is met:

- `stop_details` in the latest response has no token of type `available`.
- The job has reached the limit chosen before launch.

In the first case, check `stop_reason` next to decide what happens to the response.